**Q: I'm new to the S&P Global plugin in Anthropic's financial-services repo. When I run the single-company earnings preview, what does it do first?**

The earnings-preview-single skill in the S&P Global plugin (anthropics/financial-services on GitHub) begins with Phase 1, Company Profile & Setup. It tells Claude to parse one company ticker from `$ARGUMENTS`, stripping whitespace, and to create the working directory:

```
mkdir -p /tmp/earnings-preview
```

Claude then makes four calls in order. `get_latest()` establishes the current reporting period. `get_info_from_identifiers` supplies the market cap and industry. `get_company_summary_from_identifiers` supplies the business description. `get_next_earnings_from_identifiers` supplies the date of the upcoming earnings and the name of the fiscal quarter.